**Fable and Mythos with the computer toolset**

*The samples all use an Opus model, so I concluded Fable and Mythos can't drive a browser or desktop through the SDK. True?*

False. A sample showing `claude-opus-5-6` is just one valid choice. The browser and computer toolsets in Anthropic's Python and TypeScript SDKs, both in beta, support three Fable models and three Mythos models:

- Fable: `claude-fable-5-2`, `claude-fable-5-1`, `claude-fable-5`
- Mythos: `claude-mythos-5-2`, `claude-mythos-5-1`, `claude-mythos-5`

To use one, set it as the `model` value when you create the tool runner, for instance `model="claude-fable-5-2"` in Python or `model: "claude-mythos-5-2"` in TypeScript. You still pass your driver instance, the object that operates the browser or desktop, in `tools`.